**Q: New to Claude Platform here. If I sign up and get an API key, can I start calling Claude Mythos 5 right away?**

Signing up isn't enough, because Claude Mythos 5 (`claude-mythos-5`) requires verification. Only organizations verified through one of Anthropic's verification programs can use it, and the Cyber Verification Program is one example of such a program. To ask for access, find the program that covers your use case and have your organization apply to it. The model's status reflects this gate: it is listed as "Active (verification required)." Claude Mythos 5 is the same model as Claude Fable 5, offered under the Mythos name for defensive cybersecurity work.